# Troubleshooting: token counts on Claude OpenTelemetry spans don't match

These entries cover the token usage attributes on OpenTelemetry spans from the Claude API (API spans) and the Anthropic SDK (SDK spans). The values are integers for the span's own step, such as the request or the model request.

**Input tokens look too high after adding the cache figures.**
`gen_ai.usage.input_tokens` already includes cache reads and writes. The tokens in `gen_ai.usage.cache_read.input_tokens` (read from the prompt cache) and `gen_ai.usage.cache_write.input_tokens` (written to it) are part of that number, so adding them counts them twice. Output is reported in `gen_ai.usage.output_tokens`.

**The SDK span shows fewer tokens than the API span, or none.**
For a Messages API request, the SDK span holds the counts that the response reports. If the request failed or was canceled, they can be lower than the API's or missing. The API span keeps its counts even when the application cancels.

**API spans show tokens that weren't billed.**
This can happen on Messages API requests. A refusal before any output isn't billed in some categories, yet its span still has its tokens.

**The 5-minute and 1-hour cache attributes are missing.**
`anthropic.usage.cache_creation.ephemeral_5m_input_tokens` and `anthropic.usage.cache_creation.ephemeral_1h_input_tokens` count the tokens written to the 5-minute cache and the 1-hour cache. Only spans for Messages API requests have them.

**Those two attributes look low on a streamed response.**
On the SDK span of a streaming response, both cover only the tokens written before the first output token.